Two integration routes connect Claude to one wealth management platform. Search and document analysis over client data and communications go straight to the Anthropic API through the Python module, while the meeting intelligence products are built with Pydantic AI, a choice that kept integration simple. The platform is Nevis, and Anthropic's case study reports that it took only days, with minimal engineering friction, for Claude to be running real operations there.